**Briefing: from fit score to saved record in List Mode**

*Subject.* The last three steps of List Mode in the Common Room plugin's prospect skill, which qualifies a list of emails, LinkedIn URLs or domains brought by a seller.

*Scoring.* Four grades are available: Strong, Possible, Poor and Unknown. Claude is told to measure each row against either the seller's own criteria or the ICP in the company context, which describes what the user's company sells and who it sells to. A grade must cite the one or two fields that decided it. Scoring from nothing more than a company's name is ruled out.

*Presentation.* Strong-fit rows lead the table, and counts accompany it. The six columns are Name / Company, Identifier, In CR?, Fit, Why and Proposed action, where CR stands for Common Room.

*Saving.* Only rows that the seller approves are written. The skill reuses its Step 5 save procedure, in which Claude shows what will be written and then dedupes, checks fit, saves, segments and reports. Each record is created from the email, LinkedIn URL or domain on its own row, or from its Prospector ID if the earlier lookup in Common Room's Prospector found one.

*Follow-up.* As part of the save step, Claude offers to enroll the Strong-fit contacts or to add them to a call list. The skill points to contact-actions for those two options.